**Half our workers run on permanent machines and half in throwaway sandboxes. After a hard kill, which ones need manual cleanup?**

Only the permanent machines. A self-hosted Managed Agents worker (beta) removes a session's memory store directories during its teardown, so a worker that is killed before teardown leaves the store's directory behind under `/mnt/memory/`. On a long-lived host, remove that leftover directory before the next session that attaches the same memory store. A sandbox that serves a single session and is then discarded needs no cleanup. In both setups, the kill costs you any memory edits that had not synced.